A developer at an architecture firm pushed a fix to the repository holding the firm's Claude plugins on Friday and assumed some overnight job would pick it up. On Monday, colleagues in claude.ai still had the old behavior.

No overnight job exists. On Team and Enterprise plans, an organization's plugin marketplace (the repository its plugins come from) never syncs on a schedule. Only two things trigger a sync. Someone who manages the organization's plugins can select **Re-sync** on the marketplace's page in **Organization settings**; the button sometimes reads **Check for updates** instead, and the same action sits in the marketplace's row menu on the **Marketplaces** tab or page. Alternatively, when **Sync automatically** is on, a push to the repository's default branch starts the sync. The developer asks an Owner to select **Re-sync**, which syncs the marketplace right away.